To find where their attention already sits, and where the quickest gains usually lie, learners in Claude Academy's AI Fluency for Builders course look for their most frequent 4D competency. They get there by labeling every goal, concern, or task in the builder brief document they made a lesson earlier as Delegation, Description, Discernment, or Diligence, whichever fits best. This tagging step opens the 4D Framework exercise titled "Map your builder brief to the 4Ds."